A museum app overlays labels on paintings, and its front end stores positions on a 0 to 1000 scale so they work at any screen size. The developer asks Claude to report locations on that same scale, and the labels are often off target.

For images sent through the Claude API to any model, the prompt should request absolute pixel coordinates, because Claude does poorly with normalized ones such as 0 to 1000. A suitable wording is: "Give the bounding box of each figure in absolute pixel coordinates."

The normalization then happens in her own code. Pixels refer to the image Claude processed, after any resize, so that size is the divisor in this Python example:

```python
x_norm = x / resized_width * 1000
y_norm = y / resized_height * 1000
```

For an image within the model's limits, those values are simply its own width and height.